Removing the last address from the recipient list is the wrong way to silence risk detection email in self-hosted Claude Managed Agents, since an empty list keeps the server from starting. The emails in question report an agent that risk detection paused or new high-risk sessions from a daily check. If nobody should receive them, delete the entire `mail` section. If only you want out, ask an administrator to take your address off the list and apply the change. That list is `mail.recipients`.